`"trigger": {"type": "input_tokens", "value": N}` moves the point at which threshold compaction starts. Threshold compaction is the beta Claude Messages API feature (header `compact-2026-01-12`) that summarizes older context automatically, and the trigger belongs inside its `compact_20260112` edit. N must be 50,000 or more, and it defaults to 150,000. The `type` has to be `input_tokens`, since no other trigger type is supported. This edit sets the threshold to 80,000 input tokens:

```json
{
  "type": "compact_20260112",
  "trigger": {"type": "input_tokens", "value": 80000}
}
```